**Q: Does the MCP server that comes with the Eksplane plugin make changes to my setup? I assumed it was the part that writes things.**

No. The Eksplane MCP server included with the Eksplane plugin for Claude is read-only. It connects to eksplane.xyz, and the marketplace listing names six things it provides: trial guidance, what is proven, docs, example config, config checks and plan review. Its role is to supply information and checks. Applying Eksplane changes is described under the plugin's deploy skill, and installing the platform is described under its setup skill, both of which are listed separately from the MCP server.